**Writing tests for the webhook handler's responses**

*I want one test per outcome for Anthropic's sample Python webhook handler for Claude Managed Agents self-hosted workers (beta). What cases exist, and what should I assert?*

Four outcomes are possible, each a body paired with a status code:

| Situation | Status | Body |
| --- | --- | --- |
| Signature doesn't verify | 401 | `{"error": "signature verification failed"}` |
| `event.data.type` isn't `session.status_run_started` | 200 | `{"status": "ignored"}` |
| Canceled while waiting on the work | 503 | `{"status": "shutting down"}` |
| Queued work finished | 200 | `{"status": "ok"}` |

Two rows share status 200, so assert on the body too. The handler returns each pair as a tuple with the dict first, for example `return {"status": "ignored"}, 200`. The `ok` response comes only after the queued work has completed.